"PR Steward isn't available for your organization." is a message that the **Claude Ship** page can show while you set up PR Steward, the Claude Code feature that watches GitHub pull requests. Begin by checking the PR Steward requirements. Then look at the **Runs for** setting: if its value is **Listed users only**, add a username.